# Troubleshooting slow tool calls with async tools on the Messages API

Async tools are a stable Claude Messages API feature on select models, such as Claude Haiku 5.5. The application answers a slow call with a running result (a `tool_result` block with `status: "running"`) and later sends a final result (any other `tool_result` block).

## Quick results are stuck behind a slow tool

Without async tools, Claude receives no results until the slow tool returns, even from faster tools called alongside it. Check the slow call's first result, the one in the `user` message right after the call. The call is async only if that first result is a running result.

## The job is done, but the call still counts as running

The API learns a call's state only from the conversation. An async call remains running until its final result appears in `messages`, so send that result.

## A stalled job never times out

The API measures no timeout and holds no connection open during a wait. Running the work and doing the waiting both belong to your application.

## You can't tell which calls are open

The API doesn't report running calls. Your application keeps track of them and sends each result when it's ready.

## Claude called the wait tool and nothing happened

Your application declares the wait tool in `tools` and must answer calls to it. Claude uses it when it has nothing else to do or say until a result comes in.

## Claude ended its turn before the outcome arrived

That's an allowed path, for example when Claude answers the user. Whether Claude waits or ends its turn, the slow call continues until a later message delivers its outcome.